**Setting up config for a Zoom App. Which environment variables do I need, and where does each value come from?**

The zoom-apps-sdk skill in the partner-built Zoom plugin, in Anthropic's knowledge-work-plugins repository, lists five:

- `ZOOM_APP_CLIENT_ID` is the app's client ID, found in Zoom Marketplace under the app's App Credentials.
- `ZOOM_APP_CLIENT_SECRET` is the client secret, from the same App Credentials page.
- `ZOOM_APP_REDIRECT_URI` is the OAuth redirect URL, made from your server URL plus `/auth`.
- `SESSION_SECRET` signs cookies, and you generate it yourself as a random string.
- `ZOOM_HOST` is the Zoom host URL, either `https://zoom.us` or `https://zoomgov.com`.

Only the first two are copied from Marketplace.